**Utility scripts in Agent Skills**

A utility script is a pre-made program bundled with an Agent Skill. Claude can run it through bash without loading the script's full contents into context, so only its output consumes tokens. For example:

```bash
python scripts/analyze_form.py input.pdf > fields.json
```

Authors should prefer scripts for deterministic operations. Writing `validate_form.py` and shipping it with the Skill is better than asking Claude to generate validation code.